**Q: My requests to the Claude API keep failing with a connection error. Is Anthropic's service down?**

Probably not. A Claude API connection error usually indicates an issue on your end, and it is potentially related to your firewall, your network, or a VPN. Before assuming an outage, look at the path your request takes out of your own machine. See whether firewall rules or network restrictions are blocking traffic to the Claude API endpoint, and adjust those settings so the connection is allowed. Also confirm that you aren't connected to a VPN while the request runs. The word "usually" matters here: a local cause is the typical explanation, not a guarantee. If you work through those checks and still need help, Anthropic's Support team is reachable through the Claude Help Center or your Claude Console account.